Blocking a prompt in Claude Code also halts the shell commands embedded in a skill or custom slash command, a behavior that arrived in version 2.1.299 on October 14, 2026. It follows from the release moving `UserPromptSubmit` hooks ahead of skill and command expansion. One consequence matters to skill authors: a hook of this type placed in a skill's front matter does not run on the invoking prompt, and its first run comes on the prompt that follows.